The team behind a game studio's chat moderation bot pasted SPIRE's signing keys into their Anthropic setup once and planned to leave them there. That plan fails quickly. SPIRE rotates its JWT signing keys frequently, by default on the same schedule as its CA (`ca_ttl`, 24 hours).

When a Claude API Workload Identity Federation issuer is registered with an inline JSON Web Key Set (JWKS) rather than a discovery URL, the key list must be updated every time SPIRE rotates. Each rotation has two steps. Add the new key before workloads start presenting JWT-SVIDs (SPIRE's signed identity tokens) that use it. Later, remove superseded keys once the tokens signed with them have expired. The removal matters because stale keys left in an inline JWKS remain trusted indefinitely.